**I'm looking at the Code with Claude session called "Build a production-ready agent with Claude Managed Agents". Is that a talk where someone presents slides, or do you actually build something?**

You build something. "Build a production-ready agent with Claude Managed Agents" is a hands-on build session at Code with Claude. Participants start from scratch and deploy a production-ready agent using Claude Managed Agents. The work continues after deployment: once the agent is deployed, participants debug it and monitor it live in the developer console. The session therefore has two parts, first the deployment and then the debugging and monitoring.